Medical device research involving a 510(k) database search, premarket approval (PMA), predicate devices or substantial equivalence is supported by a free plugin in the Claude marketplace. The device topics on its listing further include GUDID, UDI, AI-enabled devices, EU MDR and IVDR. This plugin is Arca Life Sciences, published under the title Arca FDA, Trials & PubMed, and it searches the records Arca mirrors.